**Faster Slack replies and clearer reasons for a stopped action**

Searching Slack, reading a thread and finding people are read-only lookups, and from September 10, 2026, Claude carried out several of them simultaneously to reply faster. A second improvement helped users understand why something had not happened: Claude identified the cause as missing access, a permission check, or its own choice to confirm first. The Claude Code 2.1.268 release notes listed both under Claude Tag.